How can a reply be a complete recap and also stay within three sentences? One support-desk prompt for Claude Opus 5 asked for both, and it required confirmation before every refund while ordering eligible refunds processed immediately. Its mandatory 6-step script and "investigate fully" line forced four tool calls on a "where's my package" ticket. It also carried a `<scratchpad>` with "reason step by step," something now handled by a request parameter instead of prose. All of these were reported by Claude Code's `/claude-api prompt-audit`.